**What is the Control Plane plugin on the Claude marketplace, and which clouds does it cover?**

Control Plane is a plugin listed on the Claude marketplace at claude.com/marketplace/plugins/controlplane, with the tagline "Deploy, scale, and debug cloud apps from one platform". Its listing describes Control Plane as running containerized apps across several environments as a single platform. The environments it names are AWS, GCP, Azure, Oracle Cloud, and the user's own hardware. That last item means the platform extends beyond the four public clouds to machines you own.